A fresh read of a Claude Tag Bundle's repositories should come before any update built from a list you keep elsewhere, such as in version control. Use the read to bring the stored names up to date. The risk it addresses is renaming: if a GitHub repository was renamed and a different repository took its former name, the old name can grant access to that other repository. This applies to the Claude Tag API, in beta for Claude Enterprise organizations only.